The routine registry in Anthropic's oncall-kit is a channel canvas, or a pinned message where canvases aren't available, titled "Standing work in this channel". The `oncall-setup` skill has Claude create or update it in Phase 4 (Install), after the routines are pasted. It lists every routine's name, schedule, one-line purpose, live-or-shadow status and last-changed date. Humans install the routines, and Claude keeps the registry current whenever standing work changes.